**When reconnecting the integration would not help**

Olumide, a product manager, uses an integration he set up on claude.ai from inside Claude Code. One morning it stops answering with an unauthorized error. He opens the server list expecting a prompt to authorize it again, and the prompt isn't there.

Claude Code is behaving as designed. It normally flags a remote MCP (Model Context Protocol) server in `/mcp` as needing authentication when a server he hasn't signed in to returns `401 Unauthorized` or `403 Forbidden`. A claude.ai connector gets different handling when the `401` is caused by claude.ai rejecting his session token. In that case the connector isn't flagged, because authorizing the connector again can't repair his login.

Claude Code shows the session-token-rejected state instead. That state tells Olumide that the rejected item is his session token, so his login is the thing to look at rather than the connector's authorization.